# How to extract a bill of materials whose assemblies contain subassemblies

A bicycle contains wheels, and a wheel contains a hub and spokes. To get that hierarchy from claude-sonnet-5-6 through structured outputs (schema-constrained JSON on the Claude API), avoid a schema that refers to itself.

1. **Rule out recursion through definitions.** A `part` entry in `$defs` or `definitions` that refers back to `part` is recursive and returns a 400 error.
2. **Rule out the root reference too.** The API accepts `"$ref": "#"` outside `$defs` and `definitions`, yet recursive schemas remain unsupported.
3. **Flatten the tree.** Return one array in which each item names its parent, then rebuild the nesting in code.
4. **Keep references local.** A non-recursive `$ref` into `$defs` is supported. An external one, like `'$ref': 'http://...'`, returns a 400 error.
5. **Close every object.** The root and the `part` definition each need `"additionalProperties": false`, and any other value is a 400 error. List mandatory keys in `required`.

```json
{
  "type": "object",
  "properties": {
    "parts": { "type": "array", "items": { "$ref": "#/$defs/part" } }
  },
  "required": ["parts"],
  "additionalProperties": false,
  "$defs": {
    "part": {
      "type": "object",
      "properties": {
        "name": { "type": "string" },
        "parent": { "type": ["string", "null"] },
        "quantity": { "type": "integer" }
      },
      "required": ["name", "parent", "quantity"],
      "additionalProperties": false
    }
  }
}
```

If you later add a constraint that structured outputs don't support, most SDK helpers can transform the schema. An unsupported feature that does reach the API comes back as a 400 error with details. Claude 5.5 and earlier models follow some different rules and limits.